An IT administrator at a manufacturing company has set up a service that exposes the plant's maintenance records to AI tools. It runs on the internal network, behind the company firewall, and she wants to know whether an AI agent can still get to it.

It can, through MCP tunnels. In the Model Context Protocol (MCP), the open standard for connecting large language models to external systems, an application makes its tools and data available through an MCP Server, and an AI agent connects to it through an MCP Client. According to Anthropic, agents can reach MCP servers located behind an organization's firewall through MCP tunnels. This means that an agent's reach covers internal servers like hers, in addition to the thousands of servers built by the community.